If Claude Code asks you before one of Claude's shell commands contacts a package registry or some other site you haven't allowed, that is the default for the Manual permission mode when the sandbox is on. The same connection can go through silently in `bypassPermissions` mode, where no prompt is needed. This network check is part of Bash sandboxing, the Claude Code feature that limits Claude's shell commands while they run.